Suppose a script inside a Claude Code session calls the Claude API using a key issued to another organization, and that session's traffic passes through a self-hosted Agent Proxy. Unless the proxy setup allows API keys from that other organization, the call can be refused. What the script sees is HTTP status 403 with the message `Access restricted by network policy. Contact IT Administrator.` Other causes can produce the same wording, but when the key's owner is a second organization, the remedy is to allow that organization's keys through the Agent Proxy.